**From a Claude Tag object to its event word**

Slack channels and Slack workspaces in Claude Tag both go by one word in Activity Feed event names: agent. A Bundle appears as a proxy profile. Domain entries share a word with the hosts and paths that receive a Bundle credential, and that word is proxy rule. So an attached Bundle is reported as `ccr_agent_proxy_profile_bound`, and a new domain entry as `ccr_agent_proxy_rule_created`. All of these names start with `ccr_agent_`. The Claude Tag API itself is in beta for Claude Enterprise organizations.